**Troubleshooting: an MCP client keeps asking the user to re-authenticate**

*Symptom.* A Model Context Protocol (MCP) client completes an authorization code grant, receives no refresh token, and sends the user back through authentication frequently.

*Background.* MCP proposal SEP-2207 (created 2026-02-04) described this pattern. It observed that Authorization Servers can differ in whether they issue refresh tokens for an authorization code grant, especially when the client has not specified `refresh_token` as a grant type or has not requested `offline_access`, the scope for asking for a refresh token explicitly. It also reported that major clients such as Cursor, Claude and VS Code were not requesting `offline_access`, because they did not know whether the Authorization Server supported, expected or required it.

*Check 1: can the client store refresh tokens securely?* The proposal's client guidance covers only clients that can and that intend to use them. SEP-2207 named two harms from inconsistent implementations: poor user experience from frequent re-authentication, and security issues such as refresh tokens issued to clients unable to keep them safe. Fixing the first by causing the second is no fix.

*Check 2: does the client metadata advertise support?* An eligible client SHOULD have `refresh_token` in `grant_types`. Add it if it is missing.

*Check 3: was `offline_access` requested?* If the Authorization Server metadata lists it in `scopes_supported`, a client that wants a refresh token MAY add it to the authorization request.

*If all checks pass and no token arrives.* The outcome is permitted. The Authorization Server decides according to its policies, and clients MUST NOT assume that either signal guarantees a refresh token.

SEP-2207 is a historical record of the accepted design, so consult the current MCP specification and its changelog for present requirements.